**`add` on session resources**

`sessions.resources.add` is the method that adds a resource to a session in Claude Managed Agents (beta). It stands where other resources have `create`. Go follows the same naming with `Add`. Four more methods retrieve, update, list and delete session resources, and none archives them.

```
Python / TypeScript: client.beta.sessions.resources.add / retrieve / update / list / delete
Go:                  client.Beta.Sessions.Resources.Add / Get / Update / List / Delete
```